**I want to try summarized thinking from the terminal first, then port it to Python. What do both versions look like on Claude Opus 5.6?**

Both set `type` to `adaptive`, which lets Claude determine when and how much to think, and `display` to `summarized`, which returns a summary of the thinking. The CLI takes YAML through `ant messages create`:

```bash
ant messages create <<'YAML'
model: claude-opus-5-6
max_tokens: 16000
thinking:
  type: adaptive
  display: summarized
messages:
  - role: user
    content: Plan a no-downtime move of a 2 TB orders table.
YAML
```

With the Anthropic Python SDK, loop over `response.content` and branch on `block.type`. The summary is in `block.thinking`, and the answer is in `block.text`:

```python
import anthropic

client = anthropic.Anthropic()

response = client.messages.create(
    model="claude-opus-5-6",
    max_tokens=16000,
    thinking={"type": "adaptive", "display": "summarized"},
    messages=[{"role": "user", "content": "Plan a no-downtime move of a 2 TB orders table."}],
)

for block in response.content:
    if block.type == "thinking":
        print(block.thinking)
    elif block.type == "text":
        print(block.text)
```